To decide which channel plugins can push messages in Claude Code, an administrator substitutes the organization's own list for Anthropic's default allowlist. Setting the custom list replaces the default rather than adding to it. The list depends on channels being allowed for the organization, which means `channelsEnabled: true` must be present. The list itself goes in `allowedChannelPlugins`, and Claude Code reads both keys only from managed settings.